After a reorganization, Hana's data team became the analytics team, and she would like the automated identity called `data-nightly-job` to carry the new label. She assumes a quick API edit will rename it.

A rename is not possible. With the Claude API's Update Service Account endpoint (`POST /v1/organizations/service_accounts/{service_account_id}`), exactly two fields of a service account, a named non-human identity in the organization, are mutable: `description` and `organization_role`. The `name` cannot be changed.

What Hana can do is record the new ownership in the description, which holds up to 2000 characters:

```json
{"description": "Nightly job, now owned by the analytics team"}
```

Leaving `organization_role` out of the body keeps the role as it was. The call needs an OAuth access token with the `org:admin` scope rather than an Admin API key.